The night before a lab meeting, a postdoc wants small fixes to a plot without anything else shifting, and she is torn between keeping and dropping some outliers. Claude Science handles both through plain-language iteration.

She can click directly on the figure to drop an annotation, or just ask: drop the gridlines, make the axis log scale, switch to a colorblind-safe palette, or run it again without the outliers. The agent reads the exact code that produced the artifact and edits it surgically, rather than regenerating something that looks roughly right. Every version is saved with its provenance intact.

For the outlier question, she can fork the session. Forking works from any point and lets her explore two approaches in parallel without losing the original thread.